A project report that mentions no risk gives an extraction prompt nothing to put into words, so the correct output is JSON's empty value, `null`. An exact match in code can confirm that value, even for a field that an LLM judge (a second model checking answers) usually grades. Claude Academy's eval for the fictional consultancy Meridian handles such reports this way for its `top_risk` field.